Hana runs a translation service and has thousands of product descriptions to send to Claude overnight. She is writing the database table that will track each submission and wants to know what comes back when she submits one.

The Message Batches API in the Claude API processes many Messages API requests at once. A successful call to `POST /v1/messages/batches` returns HTTP 200 with a Message Batch object. Its fields are `id`, `type` (always `"message_batch"`), `processing_status`, `request_counts`, `results_url`, and five timestamps: `created_at`, `expires_at`, `ended_at`, `cancel_initiated_at` and `archived_at`.

Hana can store `id` as her key and `processing_status` as the state, which is `"in_progress"`, `"canceling"` or `"ended"`. Her columns for `results_url`, `ended_at`, `cancel_initiated_at` and `archived_at` must allow null, because each of those fields is a string or null.